**Unlinking automatically when a customer cancels**

An account-cancellation job written in Python can end the customer's Linked billing connection without anyone opening the Claude Console. It needs the connection ID saved at linking, your app's client ID, and a client assertion, the JWT that authenticates your app. No extra HTTP library is required, since the Anthropic SDK brings `httpx2`. The job posts these values to the revoke endpoint on `auth.claude.com`, which is part of the Claude Platform OAuth beta.

```python
import httpx2

body = {
    "client_id": "clid_01ABcDeFgHiJkLmNoPqRsTuV",
    "client_assertion_type": "urn:ietf:params:oauth:client-assertion-type:jwt-bearer",
    "client_assertion": "YOUR_CLIENT_ASSERTION_JWT",
    "connection_id": "ocon_01HV9Z",
}
url = "https://auth.claude.com/v1/oauth/revoke"

response = httpx2.post(url, json=body, timeout=10)
if not response.is_success:
    raise RuntimeError(f"Revoke failed: {response.status_code} {response.text}")
print(response.json()["revoked_connection_ids"])
```